Search results or product picks shown inline in chat can be laid out as a row of fixed-width cards that the user scrolls sideways. The row is a flex container with `overflow-x: auto`, and its scrollbar is hidden by two rules, `scrollbar-width: none` and `.rail::-webkit-scrollbar { display: none; }`. Cards keep their size through `flex: 0 0 220px`, and the markup is one element:

```html
<div class="rail" id="rail"></div>
```

This layout is the template titled "Carousel (multi-item display with actions)" in the widget-templates reference of `build-mcp-app`, a skill in the mcp-server-dev plugin of anthropics/claude-plugins-official.